**What's worth reading before I click enable on HIPAA readiness for Claude Platform on AWS?**

Check two things first: the feature eligibility table, and the list titled "What HIPAA readiness does not cover". Do it before enabling, because there is no way back. Once HIPAA readiness is on for your organization on Claude Platform on AWS, the configuration is permanent and an administrator can't disable it. It also applies to the whole organization.

Anthropic's HIPAA Implementation Guide, at https://trust.anthropic.com/resources, is the fuller reference. It gives the requirements, the covered features and the points to confirm with your Anthropic account representative. Work through those points with the representative before you make the change.